`$RUNNER_TEMP/claude-security-out/reports/` is the folder where the Claude Security GitHub Action leaves the report of its vulnerability scan. The report stays on the runner. Anthropic's instructions for the action attach two cautions to it: the report's files are to be read as data, and nothing is to be run from any of the `$RUNNER_TEMP/claude-security-*` folders.